**New 400 errors on Amazon Bedrock after leaving Claude Mythos 5.1**

Code that rewrites the system prompt, alters the tool list, or edits previous messages between requests can break when an Amazon Bedrock workload moves from Claude Mythos 5.1 to Claude Mythos 5.2. Sending thinking blocks back after such an edit leads Claude Mythos 5.2 to answer with a 400 error. Test this kind of code with `claude-mythos-5-2` as the target model, and keep conversation history append-only. The mechanism behind the error is called the prefix check.